**Which parts of an MCP tunnel release are signed, and whose job is it to check?**

Three artifacts are signed by Anthropic's release workflow for MCP tunnels in Claude Enterprise: the Helm chart, the `tunnel-gateway` image (this is the proxy), and the `tunnel-client` image.

Checking them is your job. None of Helm, Argo CD or Docker validates these signatures, so a successful pull or deploy tells you nothing about them. Verify the signatures yourself, using cosign 3 or later, ahead of every install and every upgrade, not only the first time you set up the tunnel.